An intern at a screenwriting-feedback service wires up a "Reply" button in the tool the team uses to review flagged messages. He assumes the button leaves a comment and that the case stays open for others.

On Claude Platform on AWS it does more than that. Flagged messages are reviewed through the Safety Cases API, and a response is sent with this route:

```text
POST /v1/compliance/review/cases/{id}/respond
```

Responding closes the Safety Case, so the button's label should say so. The IAM action behind the route is `aws-external-anthropic:RespondToAccountComplianceReviewCase`. People who should only view cases can be left without it. For those who make the final call, grant it with `Resource: "*"`, since it is account-scoped and reaches all of the organization's cases. `AnthropicFullAccess` is the one managed policy that already includes it.